The `org_user_invite_*` activity types in the Compliance API follow an organization user invite through its life: `org_user_invite_sent`, `org_user_invite_re_sent`, `org_user_invite_accepted`, `org_user_invite_rejected` and `org_user_invite_deleted`. Two more types, `org_member_invites_enabled` and `org_member_invites_disabled`, record an admin enabling or disabling member invites for the organization. All seven are returned by `GET /v1/compliance/activities` and can be selected with `activity_types[]`.